# Code review: a pagination loop in an MCP client

A pull request adds a Python function that collects all resources from a Model Context Protocol (MCP) server, following specification version 2026-07-28. The helper `send(method, params)` is the project's own. It adds the required `_meta` fields, which every request MUST include, and returns the response's `result`.

```python
def list_resources(send):
    items, params = [], {}
    while True:
        result = send("resources/list", params)
        items += result["resources"]
        cursor = result.get("nextCursor")
        if not cursor or len(result["resources"]) < 50:
            return items
        params = {"cursor": cursor.strip("=")}
```

Passing the received `nextCursor` back as `params.cursor` is the right way to request the next page. Three details break the rules, though.

**`len(...) < 50`.** The server determines page size, and a client MUST NOT assume a fixed one. A page with fewer than 50 items would stop this loop even when a cursor was returned.

**`not cursor`.** In Python this test is also true for an empty string. MCP counts `""` as a valid cursor that MUST NOT be treated as the end of results. The only thing a client may conclude from a cursor is whether a non-null value was provided.

**`cursor.strip("=")`.** A cursor is an opaque token. Clients must not assume its format, parse it or modify it, so `eyJwYWdlIjogM30=` goes back with its final character intact.

The corrected version:

```python
def list_resources(send):
    items, params = [], {}
    while True:
        result = send("resources/list", params)
        items += result["resources"]
        cursor = result.get("nextCursor")
        if cursor is None:
            return items
        params = {"cursor": cursor}
```